# Comparison: the `sonnet` alias across Claude Code providers

The `sonnet` alias in Claude Code selects a Sonnet model without a version number, and for many releases the providers disagreed about which one.

**Anthropic API.** `sonnet` changed to Sonnet 5 in v2.1.197 and then to Sonnet 5.5 in v2.1.284.

**Google Cloud's Agent Platform and Microsoft Foundry.** Both reached Sonnet 5.5 in v2.1.332. On Foundry, that release also set `opus` to Opus 5.5 and `default` to Sonnet 5.5.

**Mantle.** In v2.1.332 it alone resolved `sonnet` to Sonnet 5.

**Amazon Bedrock Invoke API, Claude Platform on AWS, and Claude Models on Google Cloud (Anthropic managed).** Versions before v2.1.354 used Sonnet 4.5, Sonnet 4.6, and Sonnet 5.5 respectively.

Claude Code v2.1.354 changed `sonnet` to Sonnet 5.6, alongside a move of `opus` to Opus 5.6. Two exceptions came with that release:

- In Claude apps gateway sessions, the aliases resolved to the 5.6 models only after the gateway offered them.
- On the Amazon Bedrock Invoke API, EU and Asia Pacific regions could keep Sonnet 4.5 and Opus 5.5.

The account default, which `/model default` returns to, shifted in v2.1.354 as well. Wherever it had been Sonnet 5.5, for example on Microsoft Foundry, it became Sonnet 5.6. An Opus default became Opus 5.6 under two conditions: the account could use Opus 5.6, and the provider was one where `opus` resolved to that model.